A game studio uses the Claude API to write dialogue for characters, and players notice the pause. The developer has already measured caching and compared combinations of model, effort and thinking on the studio's eval, its scored set of dialogue tasks. Five more speed ideas remain on the whiteboard, and he wonders whether to switch them all on and see what happens.

In a measured latency search, the staged comparison of many speed changes, this point has a defined next step. Every other change is measured once. After that come combinations, which are sets of changes switched on together.

Combinations are tried on the best configurations, a configuration being one pairing of model, effort and thinking from the earlier sweep. So the developer measures each of the five ideas once, then tests sets of them on the sweep's leaders. A full cross of everything would be unaffordable.